**Q: Tooltip testing: can Claude park the cursor on an element by reference, without clicking it?**

It can, with `hover`. In Claude's browser use tool (`browser_toolset_20260801`), `hover` puts the pointer over its `target` and does not click. That target may be a coordinate or a referenced element, such as one tagged `[ref_2]` in the accessibility tree that `read_page` returns.

The toolset has a second pointer-moving member, `mouse_move`, but it accepts a coordinate only and can't take an element reference. For a tooltip on a known element, then, `hover` is the member that fits. Both run in the browser your application operates, and both act on the active tab unless the call supplies a `tab_id`.